An identifier that begins with `vlt_` is a vault's unique ID, and the Anthropic Terraform provider's `anthropic_beta_vaults` data source reports it in the `id` attribute of each listed vault. For a name that people can read, the attribute to use is `display_name`. Arbitrary key-value pairs attached to a vault arrive as a Map of String, under `metadata`.

```hcl
data "anthropic_beta_vaults" "all" {}

output "metadata_by_id" {
  value = { for v in data.anthropic_beta_vaults.all.items : v.id => v.metadata }
}
```